Work a little, save where things stand, then pick up again with an empty context window: current Claude models, including Claude 4.6 and later, can repeat this cycle on a complex task without losing their bearings. They manage it by pushing a small number of items forward in each stretch instead of opening every front together. The effect is most visible when a job spans several context windows or iterations. Anthropic describes the ability as state tracking in long-horizon reasoning.